A graduate student has designed a short, strongly acidic protein and wants to know how its size and charge compare with small proteins that have actually been given to patients.

Anthropic's binder-gauntlet back-tests page (`backtests.md` in the anthropics/life-sciences repository) publishes computed ranges for 24 public reference proteins, of which 16 are marketed or clinical. On several rows the two groups share the same span: 58 to 363 residues, 6.5 to 38.4 kDa, an isoelectric point of 4.04 to 9.24, a fraction of charged residues (D, E, K, R) of 0.13 to 0.34, and 0 to 9 chemical liability motifs in total. Net charge at pH 7.4 differs: −12.2 to 5.54 across all 24, and −9.59 to 5.54 across the 16.

The student can compute the sequence columns for the design with the skill's `scripts/sequence_profile.py` and set them beside these spans, remembering that they are computed descriptors, not measurements.